To pair web search results with the call that produced them in a Claude Messages API stream, compare IDs. If the search call's `server_tool_use` block has the ID `srvtoolu_014hJH82Qum7Td6UV8gDXThB`, the results block repeats that value as `tool_use_id`. Each hit lists a `title`, a `url`, `encrypted_content`, and a `page_age` that can be null. Those hits have the type `web_search_result` and fill the `content` array of the `web_search_tool_result` block.